Checking how a Zoom Events session is set up for livestreaming and changing that setup are separate API calls with separate OAuth scopes. An app that fetches the configuration uses `zoom_events:read:session_livestream_config`. An app that modifies it uses `zoom_events:update:session_livestream_config`. Either string can carry an `:admin` suffix as its second listed form. Both endpoints belong to the Sessions group in the Granular OAuth Scopes reference of the partner-built Zoom plugin, which Anthropic's knowledge-work-plugins repository hosts on GitHub.